The build for a recipe-planning app fails with "type or namespace not found." Its developer pasted in C# code that creates an agent for Claude Managed Agents (beta), and the compiler can't resolve `BetaManagedAgentsModelConfigParams` or `BetaCloudConfigParams`. He has been trying `using` lines at random.

The Anthropic C# SDK follows a pattern that ends the guessing: a Managed Agents type lives in the namespace named after its resource. Types for `client.Beta.Vaults` are in `Anthropic.Models.Beta.Vaults`. Agents, environments and sessions work the same way, so a file that touches all three begins like this:

```csharp
using Anthropic.Models.Beta.Agents;
using Anthropic.Models.Beta.Environments;
using Anthropic.Models.Beta.Sessions;
```

He starts from the `client.Beta` resource that a call goes through and imports the matching namespace. When he isn't sure of a type's exact name, he looks it up in the SDK repository.